**I want to pan a remote participant's camera from my Zoom Meeting SDK app. What's the sequence before I can start moving it?**

Start with `GetMeetingCameraHelper(targetUserId)` on the video controller. It returns an `IMeetingCameraHelper`, the helper for remote pan-tilt-zoom control, and null means the user was not found or has no controllable camera. The Zoom plugin's example then checks `CanControlCamera()`. If that is true, control is already held and it proceeds at once. Otherwise it calls `RequestControlRemoteCamera()` and waits for the `onCameraControlRequestResult` callback.

```cpp
m_currentCameraHelper = m_videoCtrl->GetMeetingCameraHelper(targetUserId);
if (!m_currentCameraHelper) {
    return;
}
if (m_currentCameraHelper->CanControlCamera()) {
    OnCameraControlGranted();
} else {
    m_currentCameraHelper->RequestControlRemoteCamera();
}
```

`OnCameraControlGranted()` is the example's own method, which calls `TurnLeft(30)` and `TurnUp(20)`.